**A refusal in place of a 429 or 529**

An error handler that watches for 429 and 529 won't see those errors when they come from a fallback model. What arrives is the refusal from the model that declined, with the rate-limited or overloaded model named in `stop_details.recommended_model`. The handler still needs its server-error path, since a failure after the fallback model's attempt has begun is returned the way it is on a direct request. Both rules belong to server-side fallback on the Claude API, which is in beta.